**Decision guide: what goes in the `agent` argument of a Claude Managed Agents session (Python)**

In Claude Managed Agents, an agent is the saved object that carries `model`, `system` and `tools`, and a session is started with a reference to it through `client.beta.sessions.create` in the `anthropic` Python SDK. Three questions settle what to pass.

**1. Does the agent exist yet?** If it does not, stop here. A session depends on an agent that is already there, so `agents.create()` comes first. Do that once, during setup, and save the returned ID. Agents persist and are versioned, so every later session reuses the saved ID and the request path never calls `agents.create`.

**2. Is the agent's saved configuration right for this run?** If so, refer to the agent in one of two accepted ways. One is the bare ID, `agent=agent.id`. The other is an object that names both ID and version:

```python
session = client.beta.sessions.create(
    agent={"type": "agent", "id": agent.id, "version": agent.version},
    environment_id=environment.id,
    async_tools={"type": "enabled"},
)
print(session.id, session.status)
```

Here `agent` and `environment` are the objects returned by earlier create calls. The session that comes back exposes `id` and `status`.

**3. Does one run need a different model, system prompt or tool list?** Use the `agent_with_overrides` form of the `agent` parameter. An override of `model`, `system` or `tools` made this way applies to that session only. It still requires an existing agent.

| Situation | What to do |
|---|---|
| No agent yet | Create one in setup and store its ID |
| Saved settings fit | `agent=agent.id`, or the `type`/`id`/`version` object |
| One session must differ | The `agent_with_overrides` form |